**Won't starting the runner a second time redo cases that already finished?**

*In my old eval scripts a rerun meant starting from zero, so I've avoided it.*

The runner in the `/claude-api hillclimb` loop resumes where it stopped. Resume is idempotent at (case, rep), meaning progress is tracked per case and per repetition, so repeating the command is safe. That makes re-launching the identical command the fix for two problems. One is a background runner that was stopped at its time limit. The other is a round whose `vN/results.jsonl` (where `vN` is that round's directory) holds fewer than the expected N×R rows, cases times reps. After the second launch exits, count the rows again and confirm that `vN/summary.json` exists.